**Questions and Answers: Roles and Origins of an RBAC Group in Terraform**

*Which resource is involved?*
The resource is `anthropic_beta_rbac_group`, part of the Anthropic Terraform provider in the GitHub repository anthropics/terraform-provider-anthropic. It manages an RBAC (role-based access control) Group of an Anthropic organization as code. Because the provider is pre-release software in public beta, breaking changes may arrive that require a configuration to be updated.

*Can the resource attach a role to a group?*
No. Its `role_ids` attribute, a List of String, reports the IDs of the RBAC Roles attached to the group, but it is read-only. Role attachment is handled in the admin settings, and this API offers it for reading only.

*Does a `null` in `role_ids` mean that the group has no roles?*
It does not. A `null` signals that role data was temporarily unavailable. Retrying is the way to distinguish that case from an empty list.

*How can someone tell whether the identity provider created a group?*
The read-only String attribute `source_type` answers this. A group provisioned by the identity provider shows `"scim"`. One that was created directly, such as in the organization's admin settings, shows `"direct"`.

*Could `source_type` hold a third value?*
The available values listed for it are `"direct"` and `"scim"`, and those two are the only ones.